**Finding where the agent sees its memory files**

After you attach a memory store (a persistent container for text files) to a Claude Managed Agents session, you may want the exact location that the agent reads from and writes to. The session creation response already includes it. With the Anthropic Python SDK, walk through `session.resources`, pick the entries whose `type` equals `"memory_store"`, and read `mount_path`. Memory stores are in public beta, so the API can still change.

```python
# agent, environment and memory_resource were set up earlier
session = client.beta.sessions.create(
    agent={"type": "agent", "id": agent.id, "version": agent.version},
    environment_id=environment.id,
    resources=[memory_resource],
)
for resource in session.resources:
    if resource.type == "memory_store":
        print(resource.mount_path)
```